**Four fields on an Inference hooks `tool_result`**

In Inference hooks, the Claude Enterprise feature that sends transcripts to your AI security server, a block of type `tool_result` has these fields:

- `content`: the tool's output as text, its parts joined by newlines. Placeholder markers replace binary parts such as images, and raw bytes are never sent.
- `is_error`: whether the call failed.
- `tool_use_id`: the `id` of the matching `tool_use` block.
- `tool_name`: the name of the tool, included so a policy can depend on tool identity without looking up an earlier block.